**My understanding is that in canvas-design the philosophy sets the look and the user's topic supplies the meaning underneath. Have I got that right?**

Yes, that matches how Anthropic's canvas-design skill divides the roles. The design philosophy, the manifesto-like document Claude writes first, provides the aesthetic language. The topic that Claude deduces from the user's original request provides what the skill calls the "soul". Its phrase for this is "the quiet conceptual DNA woven invisibly into form, color, and composition." Claude begins the canvas only with both established: the philosophy as the visual vocabulary and the deduced topic as the concept running beneath it.